**A conversation about a streaming tutor app on Claude Mythos 5.2**

**Priya:** Students pause for ten or fifteen minutes to work on a problem, and our prompt cache entry expires after five. I was going to switch to the 1-hour TTL.

**Marco:** On Claude Mythos 5.2 that is usually the more expensive route, because a 1-hour write costs 2x the base input price. Keep the default 5-minute TTL and send a keep-alive.

**Priya:** What goes in that request?

**Marco:** It is the previous request again, with `max_tokens: 0`, sent shortly before the entry would lapse. The timer resets, and we pay for a cache read and no output tokens.

**Priya:** Why does it win on this model?

**Marco:** Reads cost 0.025x the base input price on Claude Fable 5.2, Claude Fable 5.1 and their Mythos counterparts. They cost 0.05x on Claude Opus 5.6, Claude Opus 5.5, Claude Sonnet 5.6 and Claude Sonnet 5.5, and 0.1x on other models. For us a read is nearly free, and a miss is far more costly relative to a hit.

**Priya:** Our app streams every reply, though.

**Marco:** The keep-alive has to go out with `stream` off, since `stream: true` is rejected with `max_tokens: 0`. We lose nothing, because streaming only affects transport and is not in the cached prefix. Structured outputs and Message Batches are rejected with `max_tokens: 0` too, but we use neither.

**Priya:** When would you reconsider?

**Marco:** I would if pauses regularly approached an hour. The keep-alive's advantage stops holding there.

**Priya:** We also brush against our input-token rate limit.

**Marco:** Warm entries can help with that. On the Claude API, most models exclude cache reads from input-token rate limits, with Haiku 3.5 as the documented exception.